**Marketplace type and the plugin delete endpoint**

The plugin delete endpoint, `DELETE /v1/organizations/plugins/{plugin_id}`, succeeds or fails according to the marketplace that holds the plugin. In the Claude Enterprise Plugins API, every plugin in a `manual` marketplace is eligible for permanent deletion. A plugin whose marketplace is synchronized from Git is refused with `400`. Two routes remove such a plugin: take it out of the Git repository, or remove the whole marketplace in claude.ai.